A plain model ID string names the model for a Claude Managed Agents agent and says nothing else about it. Developers using this beta who also want to choose an effort level, a speed or an inference geography switch from the string to an object. The ID moves into an `id` key, and the setting is written next to it as `effort`, `speed` or `inference_geo`. In Python, the change looks like this:

```python
agent = client.beta.agents.create(
    name="Coding Assistant",
    model={"id": "claude-opus-5-6", "effort": "high"},
    system="You are a helpful coding agent.",
)
```